**Turn on risk detection** is the button that begins setup of risk detection, the review of agent sessions for risks in self-hosted Claude Managed Agents. An administrator finds it by selecting **Risk detection** in the console on the server. After clicking it, the administrator unchecks any agents to leave out and then clicks **Turn on for all agents**, which starts the first check.